Mei administers a Claude for Enterprise organization that has already executed a Business Associate Agreement (BAA) with Anthropic. Some of her developers prefer the terminal, others a desktop window, and she wants to tell them which setups on their own machines fall under the agreement.

The HIPAA configuration for Claude Code answers this. It covers local sessions in two places: the Claude Code CLI and the Code tab in Claude Desktop. In both, the developer must be using a Claude for Enterprise account.

Her organization has two things to confirm. HIPAA must be enabled for it, and one of two configurations must be in place: the unified HIPAA configuration, or the earlier configuration for Claude Code (local mode) and Cowork (local mode). Under the HIPAA configuration, Claude Code in the Claude mobile app or routed through a third-party cloud provider or gateway stays outside the BAA.